**Q: While polling in Zoom's device flow I retry on every error until a token shows up. That's safe enough, isn't it?**

No, only two of the four listed errors call for more polling. The Zoom plugin's zoom-oauth skill assigns each one its own action. `authorization_pending` means the user hasn't authorized yet, so keep polling at the interval. `slow_down` means you are polling too fast, so increase the interval by 5 seconds. `expired_token` means the device code expired after 15 minutes, and the flow restarts from requesting a new device code. `access_denied` means the user denied authorization, and the app should handle the denial and not retry.